**The outside counsel review prompt for Claude Cowork**

The suggested prompt for an outside counsel review in Claude Cowork asks for data from the connected matter system, such as iManage or NetDocuments, and for analysis and call preparation built on it:

```
Pull the billing and matter data for this firm from the connected matter system. Flag entries that are off-pattern against our billing guidelines, list every matter drifting against its budget with the variance and driver, and draft the talking points for the relationship-partner conversation.
```

The user copies it into Claude with the working folder selected, where the billing guidelines and matter budget tracker are kept.